# How to stream a Claude reply with the Anthropic Python SDK

An app that calls `client.messages.create()` on the Claude Platform Messages API gets nothing back until Claude has written the entire reply, so its user may watch a spinner for several seconds. Streaming delivers the reply a few words at a time, which lets the user begin reading while Claude is still writing. The exact timing varies from request to request.

**Step 1: create the client.** `anthropic.Anthropic()` reads your API key from the `ANTHROPIC_API_KEY` environment variable.

**Step 2: ask for a stream.** Call `client.messages.stream()` inside a `with` block and pass it the same arguments you would give `client.messages.create()`.

**Step 3: show the text.** Loop over `stream.text_stream` and display each piece.

```python
import anthropic

client = anthropic.Anthropic()
question = (
    "Explain what a load balancer does, "
    "in three short paragraphs."
)

with client.messages.stream(
    model="claude-opus-5-5",
    max_tokens=1024,
    messages=[{"role": "user", "content": question}],
) as stream:
    for text in stream.text_stream:
        print(text, end="", flush=True)
```

On each pass through the loop, `text` holds the next few words. A streamed reply reaches the app as a series of events, and only some of them carry text. `stream.text_stream` reads every event and hands your code the text alone. One event's text can stop partway through a word.

The two extra arguments to `print` each have a job. With `end=""`, no newline follows a piece, so the pieces join into one reply. With `flush=True`, the words go on screen right away. In your own app, replace `print` with the call that puts text on your user's screen.